# How to prepare the charting script for initiating-coverage Task 4

The first two steps of Task 4 (Chart Generation) in the initiating-coverage skill, found in the anthropics/financial-services repository, get a Python script ready to draw charts.

**Step 1: set up the environment.** Install the five libraries:

```bash
pip install matplotlib seaborn pandas numpy plotly
```

Then begin the script with this header:

```python
import matplotlib.pyplot as plt
import seaborn as sns
import pandas as pd
import numpy as np
from matplotlib.patches import Rectangle
import warnings
warnings.filterwarnings('ignore')

# Set global style
plt.style.use('seaborn-v0_8-darkgrid')
sns.set_palette("husl")

# Global settings
DPI = 300
FIGURE_WIDTH = 10
FIGURE_HEIGHT = 6
TITLE_FONT_SIZE = 14
AXIS_FONT_SIZE = 12
LABEL_FONT_SIZE = 10
```

The header brings in pyplot, seaborn, pandas, numpy and the `Rectangle` patch, and it silences warnings. It applies the `seaborn-v0_8-darkgrid` style with the `husl` palette. Its constants fix a resolution of 300 DPI, a 10 by 6 figure, and font sizes of 14 for titles, 12 for axes and 10 for labels.

**Step 2: extract the data.** Pull revenue by product and revenue by geography from the financial model built in Task 2, either by reading the Excel file or by typing the values in from the model. Add series for gross margin, EBITDA margin and free cash flow (FCF) margin. From the Task 3 valuation, bring in the discounted cash flow (DCF) sensitivity data. Store it as a NumPy array of price per share in which each row is a WACC (weighted average cost of capital) value and each column is a terminal growth rate.

The skill's own code fills these variables with illustrative sample numbers, such as `product_a = [100, 120, 145, 175, 210, 252, 302, 363, 435, 522]`.